The investigation checklist for the `incident-investigate` skill, in Anthropic's claude-tag-oncall plugin, says an error count must always become a rate against the matching denominator, with that denominator named. Its illustration: "500 errors" over an hour at 50k rpm is 0.017%. It also asks that numerator, denominator and ratio be quoted together, because a ratio can fall while absolute failures rise if the denominator moved too, as when clients give up during an outage. Every posted number should carry its unit: ms vs s, bytes vs bits, per-second vs per-minute, percent vs ratio.